# Decision guide: the Agent SDK reports success but structured_output is empty

In the Python and TypeScript Agent SDKs, `structured_output` is the field of the result message that holds output validated against your schema. Work through these questions when it is missing.

**1. Is `subtype` equal to `"success"` while the field is `None` (Python) or `undefined` (TypeScript)?**
That combination can occur. The run completed without producing validated output. Your application should handle the result as a failure, whatever the subtype says, before it looks for the reason.

**2. Is the result message's `stop_reason` equal to `"refusal"`?**
If so, Claude declined the request.

**3. Can any output satisfy the schema?**
Look for constraints that contradict each other, especially when the field is missing again and again with a schema you believed was correct. No string can match this one, because the minimum length is above the maximum:

```json
{ "type": "string", "minLength": 40, "maxLength": 20 }
```

**4. Does the schema look consistent, yet the output stays missing?**
Simplify it until outputs begin to validate. Then restore your constraints one at a time.

**5. Is the problem something the Agent SDK troubleshooting documentation does not cover?**
Check the open issues, or file a new one, in the GitHub repository for your language:

- TypeScript: https://github.com/anthropics/claude-agent-sdk-typescript/issues
- Python: https://github.com/anthropics/claude-agent-sdk-python/issues

A report should contain the full error text and the SDK version you are running.